A reviewer is reading a conversation in which Claude delivered leveled lesson materials to a history teacher. The printed plan mentions default supports and ideas for follow-up, but the chat reply only says the files are ready. Does the reply meet the requirements?

Under Anthropic's k12-lesson-differentiation skill, in the anthropics/k12-teacher-skills repository, it does not. The chat message that delivers the artifacts ends with three things, in order. First comes a learner-variability statement, given on the first output turn when Claude never asked about specific learner needs. Second come lesson-specific next steps, also on the first output turn. Third is the satisfaction ask, which checks whether the teacher is happy with all four artifacts and appears on every output turn. Each must be in the chat message itself. Saying it only inside the printed plan does not count.